A Claude user might receive a safeguards warning and want to appeal, might have questions about verifying their identity, or might want a new account after a previous one was deleted. Each case has a matching Claude Help Center article: "Safeguards warnings and appeals", "Identity verification on Claude" and "Creating a new account after deletion". Anthropic places all three in the collection called Safeguards.